Traffic to Claude Mythos 5, Claude Mythos 5.1, and Claude Mythos 5.2 all counts against a single combined rate limit on Claude Platform. The Fable models are grouped differently. Claude Fable 5 and Claude Fable 5.1 share a combined limit between the two of them, and a third model sits outside it with its own separate rate limit: Claude Fable 5.2.